Green for high values, yellow in between, red for low values: that colour scale is applied to a table of DCF price per share across discount rates and terminal growth rates. In the illustrative version, the highest price, $68, sits at a 9.0% weighted average cost of capital (WACC) with 3.5% growth, and the lowest, $36, at 12.0% WACC with 1.5% growth, so lower WACC and higher growth both lift the price. The heatmap instruction is given to Claude in the Task 3 valuation workflow of the initiating-coverage skill, part of Anthropic's financial-services GitHub repository.